A question about when a bonus is paid, how equity vests, the pay schedule or expense reimbursement falls under Compensation. One about health insurance, dental, vision, 401k, HSA/FSA or wellness belongs to Benefits, while vacation, sick leave, parental leave, bereavement and sabbatical make up PTO and Leave. These assignments come from the list of common policy topics in the policy-lookup skill of Anthropic's human-resources plugin.